A SPIRE trust domain, the `<trust-domain>` part of `spiffe://<trust-domain>/<path>`, has its own signing keys and its own OIDC Discovery Provider. For Workload Identity Federation with the Claude API, each trust domain is therefore registered with Anthropic as a separate federation issuer. Every federation rule should then be bound to the issuer that owns the SPIFFE IDs the rule matches.